**Q: Sometimes my Claude API assistant needs a full timestamp and sometimes just hours and minutes. Do I have to write two separate Python tools?**

One tool function (a Python function that Claude can call) is enough if it accepts a format parameter. `get_current_datetime` takes `date_format` so that Claude can request the time in different formats:

```python
def get_current_datetime(date_format="%Y-%m-%d %H:%M:%S"):
    if not date_format:
        raise ValueError("date_format cannot be empty")
    return datetime.now().strftime(date_format)

# Default format: "2024-01-15 14:30:25"
get_current_datetime()

# Just hour and minute: "14:30"
get_current_datetime("%H:%M")
```

With no argument, the function uses the default `"%Y-%m-%d %H:%M:%S"`, which gives year-month-day hour:minute:second, such as "2024-01-15 14:30:25". Passing `"%H:%M"` returns only the hour and minute, such as "14:30".